**Keeping a teammate working after a prompt hook objects**

A rejection from a Claude Code prompt hook does not by itself keep a teammate busy. With default settings, `ok: false` leaves the teammate idle and records the reason in its transcript. To deliver that reason to the teammate so it carries on, turn on `continueOnBlock`. This applies to `TeammateIdle` and to `TaskCompleted` at the end of a teammate's turn.

```json
{
  "hooks": {
    "TeammateIdle": [
      {
        "hooks": [
          {
            "type": "prompt",
            "prompt": "All unit tests pass",
            "continueOnBlock": true
          }
        ]
      }
    ]
  }
}
```